The developer of a bike-share analytics tool pastes rows of trip data into prompts, yet what the operations team wants is computed totals and a chart. Pasting gives Claude the data as text to read. To have Claude analyze a dataset instead, she uploads it through the Claude Files API and passes it to the code execution tool. The handoff uses a `container_upload` content block in the Messages API request, holding the `id` from the upload response:

```json
{
  "type": "container_upload",
  "file_id": "file_011CNha8iCJcU1wXNR6q4V8w"
}
```

This block type is meant for data analysis and visualization. The choice depends on the goal: a .csv file that Claude should read can go in the message as text, while a dataset to analyze goes to the code execution tool. Files created by that tool, such as charts, can be downloaded afterward.